**Credential (Claude Managed Agents vaults)**

A credential in Claude Managed Agents lives under a vault, the per-user container that holds an end user's secrets. Each credential is a pair: the URL of a Model Context Protocol (MCP) server, and the token the agent uses when calling that server. A credential for the GitHub Copilot MCP server, for example, pairs `https://api.githubcopilot.com/mcp/` with a GitHub token.